`transparency_log_leaf_index` arrives on Access Transparency events that the Compliance API's Activity Feed serves, and it records where the event sits in your organization's transparency log (beta). Pass this number as `leaf_index` when calling `GET /v1/compliance/transparency_log/inclusion` to get the proof that the event is in the log. The endpoint offers no lookup by activity ID. Because the index travels with the event itself, you always hold the value that the request needs.